**Which arguments does a threaded compaction call need in the Python SDK?**

*Sync `anthropic` client, Claude Opus 5.6. Do I pass my live list to the thread, and does only this call need the beta?*

Pass a copy, and put the beta on your ordinary conversation requests too. Background compaction (beta) summarizes the history while the chat continues, and a one-worker thread pool is enough to run it:

```python
from concurrent.futures import ThreadPoolExecutor

import anthropic

client = anthropic.Anthropic()
executor = ThreadPoolExecutor(max_workers=1)

sent = len(history)
pending = executor.submit(
    client.beta.messages.create,
    model="claude-opus-5-6",
    max_tokens=16000,
    system=SYSTEM,
    betas=["compact-2026-09-04"],
    messages=history.copy(),
    compaction={"type": "summarize"},
)
```

Here `history` is your message list and `SYSTEM` your system prompt. `compaction={"type": "summarize"}` asks for the summary, `sent` records how many messages the request holds for the later swap, and `pending` is the future you check on later turns.